# Postmortem: cache reads collapsed after a settings release

**System.** A travel-planning agent on the Claude Messages API uses several tools and prompt caching. Its prompt is split by `cache_control` breakpoints into four cached segments: tools, instructions, retrieved (RAG) context and conversation history. That layout suits agents with multiple tools, as well as RAG applications with large document contexts, long-running conversations that must keep context, and applications that optimize prompt parts independently.

**Detection.** The dashboard plots two fields from each API response: `cache_read_input_tokens`, the tokens retrieved from the cache, and `cache_creation_input_tokens`, the new tokens written at breakpoints. After the release, reads fell and writes rose in the middle of conversations.

**Cause 1: per-turn thinking changes.** The release let a router switch thinking modes and adjust the extended-mode budget on every turn. The thinking configuration is rendered into the prompt, so each such change invalidates cached message prefixes, and it can invalidate cached system prompts and tools too. The router also varied `output_config.effort`, which can have the same effect.

**Cause 2: photo uploads and tool settings.** Users could now attach a photo partway through a chat, and the router modified tool use settings for some turns. Prompt caching is supported on all active Claude models and can be combined with vision and tool use, so nothing was incompatible. However, changing whether a prompt contains images breaks the cache, and so does modifying tool use settings.

**Actions.**

1. Choose the thinking mode, budget and effort value once per conversation.
2. Hold tool use settings constant across turns.
3. Expect a new cache write on the turn where images first appear.
4. Alert when writes exceed reads for an established conversation.